A company choosing an AI pilot outside engineering and finance can look at three other functions. In customer support, teams put intelligent chatbots into service while they build AI-enhanced product features. In marketing, AI goes toward creating content, optimizing campaigns and analyzing performance across channels. In legal departments, the work is automating contract review, drafting standard documents and synthesizing research drawn from multiple sources. Anthropic describes all three sets of use cases in its Enterprise AI Transformation Guide.